# Who holds the answer when an end customer's ZDR status isn't active?

On the Claude Platform path where a vendor's end customers apply to Anthropic for zero data retention (ZDR) on Covered Models, the vendor reads each outcome from `data_retention_exemption.status` in the end customer's user profile. A status other than `active` arrives with no reason attached. The explanation sits with one of three parties, and the vendor goes to them in this order while the requests stay in the workspace with 30-day retention.

| Order | Party | What to establish |
|---|---|---|
| 1 | End customer | Is the application in review, declined, or still approved? |
| 2 | End customer | Was the user profile linked to the organization that Anthropic approved? |
| 3 | Vendor | Are the prerequisites, terms and access type in place? |
| 4 | Account team | Can Anthropic check the user profile? |

Row 3 has six parts. The organization serving end customers has a Legacy ZDR arrangement. Anthropic has approved the vendor's company for Enterprise Frontier Safeguards. The organization that creates user profiles and links is on the Claude API, set to **Customer use**, and without HIPAA readiness. An admin can accept the terms. The Platform Zero Data Retention terms were accepted. The profile's `access_type` is `application`.

Row 4 is the last resort. It applies when the end customer is approved and the status still isn't `active` after the earlier rows.

The account team also handles some setup work. A vendor on Microsoft Foundry asks the team to link its Foundry organization and to explain how approved traffic should be sent, because ZDR on a cloud platform can cover a whole account, project, or subscription.